A developer may want to hand off a complex computational task while still controlling which files go in and which results come out. On the Anthropic API, Claude can do the work by running code and iterating on a solution, while uploads and downloads remain in the developer's hands. That division of labor comes from using the code execution tool together with the Files API.